Hannah handles accounts for a public library system. A branch manager has resigned, so she opens the **Users** page in the organization admin portal of their Claude for government organization to switch him off. In the **…** menu on his card she finds a message: **Managed by your identity provider**.

That wording tells her where the change belongs. When a user's menu says **Managed by your identity provider**, the **Users** page is not the place to deactivate them, and Hannah deactivates the branch manager in the library's directory instead.

The rule works the same way in reverse. If he is rehired next year and his card shows the same message, Hannah reactivates him in the directory. The **Deactivate** and **Reactivate** actions on the **Users** page are for users whose menu doesn't carry that message.